**Briefing: How Delivery Hero Came to Prefer Claude**

*Background.* Delivery Hero, a delivery company whose tech teams are spread across dozens of regional operations, let separate teams pilot separate AI solutions starting in mid-2024. According to the Claude customer case study on the company, the pilots looked promising, yet running them in a decentralized way made it hard to measure success consistently or to push adoption at scale. Skepticism about agentic engineering persisted among many engineers in the platform organization until late 2025, when a new generation of models appeared.

*Access setup.* The company consolidated model access on Google Cloud, a platform that offers Claude and other AI models as a managed service. In front of it sits LiteLLM, a proxy that connects engineers' preferred coding tools to all of the Google Cloud models. Rodrigue Schäfer, Vice President of Platform, said the arrangement allows Delivery Hero to take up the newest models, where it might otherwise need to wait several months.

*What drove the results.* Schäfer attributed the success to model quality. "The tooling itself wasn't the main driver of the success of agentic engineering," he said. "The main driver was the new models that were substantially better in terms of quality."

*Evidence of preference.* Two measures appear in the case study:

- In a survey of Delivery Hero's CTO group, the Claude setup received nine votes and the next closest alternative received two.
- Across the central engineering teams, Claude models accounted for roughly 95% of all LiteLLM requests.

The first figure records stated opinion among technical leaders, and the second records usage through the proxy.